**Q: Okta SSO from Claude Desktop to our gateway. What values does the gateway's JWT check need?**

Three values. After a user signs in, Claude Desktop sends a per-user token on every request, and your LLM gateway validates it as a JSON Web Token (JWT) using these settings:

* **JWKS URL** (where the gateway fetches the signing keys): `https://YOUR_ORG.okta.com/oauth2/v1/keys`. For a custom Okta authorization server, take the `jwks_uri` value from that server's metadata document instead.
* **Audience**: the client ID of the Okta application you registered for Claude Desktop.
* **Issuer**: the same **Issuer URL** that you enter in Claude Desktop's **Gateway SSO IdP (OIDC)** settings, such as `https://YOUR_ORG.okta.com`.

Don't drop the audience check. It is what ties accepted tokens to this one application.